**Q: How can Java code see what the runner will send next and swap in different values? Any side effects?**

In the Claude API's Java SDK tool runner (beta), `runner.params()` returns the current parameters, and `runner.setNextParams()` replaces them for the next iteration:

```java
runner.setNextParams(runner.params().toBuilder()
    .maxTokens(2048)
    .build());
```

There is one significant side effect. Ordinarily, after a turn with tool calls, the runner appends the assistant message and tool results to its history. Calling `setNextParams()` inside the loop cancels that append. The message the runner just yielded is discarded, and the next iteration sends your parameters exactly as you supplied them. That suits retrying a turn. If you want the turn to count, include the assistant message and a tool result yourself. Call the setter only conditionally so that the loop can still exit.